Mei is a platform engineer at an agriculture-tech company that uses Claude on Google Cloud, in the Anthropic-managed offering. She signs in with `gcloud` and wants to upload her agronomists' report-writing instructions, but she is unsure which address to call and what to put in the authorization header.

For Google Cloud (Anthropic managed), the Create Skill call (beta) carries both the project and the workspace in its URL, and the bearer token comes from `gcloud auth application-default print-access-token`:

```bash
curl https://claude.googleapis.com/v1/projects/$ANTHROPIC_GOOGLE_CLOUD_PROJECT/locations/global/workspaces/$ANTHROPIC_GOOGLE_CLOUD_WORKSPACE_ID/invoke/v1/skills \
    -H 'Content-Type: multipart/form-data' \
    -H 'anthropic-version: 2026-10-21' \
    -H "Authorization: Bearer $(gcloud auth application-default print-access-token)" \
    -F 'files[]=@/path/to/file'
```

The host is `claude.googleapis.com`, the location segment is `global`, and the path ends in `/invoke/v1/skills`. The body is multipart form-data, and the files must share one top-level directory with a `SKILL.md` file at its root.